**Worker logs "refusing to start: this pod can still reach"**

*New to self-hosted Claude Managed Agents on Kubernetes. My sandbox pod won't come up and I see that message in the logs. What is it doing?*

You're seeing a failed startup check. Before starting, a sandbox tries to connect to addresses that are supposed to be blocked, and if one connects, the sandbox doesn't start. Its `worker` container then logs `refusing to start: this pod can still reach`, with the offending address right after.

Every egress mode, `publicInternet` included, tests the cluster's API Service and cloud metadata services. The `closed` and `gateway` modes add internet and DNS addresses. Look at the logged address, then check whether policies are enforced, whether a rule of yours opens it, or whether it's a node's DNS server.